Before every test run, the maintainer of a garden-design app converts site-plan PDFs into long encoded strings with a separate utility, then pastes the result into a request to the Claude API. Plain notes skip the step, so the routine has two branches to remember.

With the `ant` CLI, the conversion step can go. A file reference, which is a quoted path starting with `@`, is encoded automatically: `ant` detects the file type and turns binary files into base64. Inside a structured flag value such as `--message`, the PDF needs only this:

```yaml
{type: document, source: {type: base64, media_type: application/pdf, data: "@./scan.pdf"}}
```

When the maintainer wants to choose the encoding instead of relying on detection, two prefixes override the default. `@file://` forces the contents to go as plain text, and `@data://` forces base64.